The Update Plugin endpoint of the Claude Enterprise Plugins API, `POST /v1/organizations/plugins/{plugin_id}`, changes and pins the served version of an organization-owned Plugin, and it does not write installation settings. Those settings have their own path, `/v1/organizations/plugins/{plugin_id}/installation_settings/{target}`, which is where they are written. The body parameter of Update Plugin is `served_version_id`, the ID of the version to serve to members.